# How to Prepare an Evaluation Before Tuning a Claude Prompt

These steps draw on reference answers from the evaluation set of the Claude Cookbook guide "Retrieval augmented generation" (July 2, 2024) and on that guide's recorded run. One reference answer lists what Anthropic recommends having before prompt engineering begins: clearly defined success criteria, ways to test empirically against them, and a first draft prompt to improve.

1. **Define success in numbers.** Quantitative success metrics include F1 score, accuracy, precision and recall. Choose the ones that fit your task.

2. **Set a target for each metric.** Ground the targets in industry benchmarks, prior experiments, AI research or expert knowledge.

3. **Build an empirical test.** Claude can serve as the grader. Send it two things, the output to be graded and a detailed rubric, which is the written set of criteria for a good answer. Ask it to check the output against those criteria and to reply with a plain correct or incorrect judgment.

4. **Write a first draft prompt.** This draft is the version that later rounds of testing improve.

5. **Allow time and capacity for the run.** The guide's recorded end-to-end evaluation used Claude 3 Haiku for generation and Claude 3.5 Sonnet as judge. It covered 100 questions at roughly 6 seconds each and printed lines such as `Processed 20/100 questions. Current Accuracy: 0.6000` as it went. Full runs take a while and can run into rate limits, depending on usage tier. The guide also notes that absolute scores will differ when the evaluation is re-run on current models.